**Q: Can helpers spawn their own helpers in the Cookbook's latency team? And do they get as many turns as the lead?**

No to both. In the Claude Cookbook Python notebook "Multi-agent teams under latency pressure and budgets" (September 18, 2026), only the lead agent receives the spawn tool, `CREATE_SUBAGENTS`:

```python
# lead
tools=[*TASK_TOOLS, CREATE_SUBAGENTS, SEND_MESSAGE, WAIT_FOR_MESSAGE]
# helpers
tools=[*TASK_TOOLS, SEND_MESSAGE, WAIT_FOR_MESSAGE]
```

Everyone shares `TASK_TOOLS`, the tools you supply for the job, along with the two messaging tools. Helpers run with `max_turns=15`, while the lead keeps the default of 40 turns in `run_agent`, the function that runs one agent's Messages API loop. Each helper also gets `report_to="lead"`, so its final reply is delivered to the lead automatically when it finishes.